**I assumed Claude for Word and Excel always sends requests straight to Anthropic. We already use Bedrock, so are we out of luck?**

No, direct routing is only one of two deployment modes for Claude for M365, the add-ins for Excel, PowerPoint, Word, and Outlook. In the Anthropic first-party mode, each user signs in with a Claude account and requests travel directly to Claude. In the third-party platform mode, requests are routed through Amazon Bedrock, Google Cloud Vertex AI, Microsoft Foundry, or an LLM gateway. Your Bedrock setup falls under the second mode. Each mode has its own architecture diagram in Anthropic's Trust Center, so review the third-party one before you roll out.